**Should the slate be wiped first?**

A grocery co-op's operations lead wants a tidy swap for the script that manages the members of its Claude organization: remove the current secret on Friday, issue another on Monday. The developer is uneasy, because the script also runs over the weekend.

That secret is an Admin API key, which lets a program manage and report on an organization. On Claude Platform, replacing one puts deletion at the end:

1. Create the new key.
2. Switch the script to it and check that its calls succeed.
3. Delete the old key.

In this order the script always has a working key, and a problem with the new one appears while the old one still exists. A Console Admin API key is deleted on the Claude Console's Admin keys page, and an Enterprise Admin API key on claude.ai's API settings page.